**`allowed_domains` and `blocked_domains` in Claude Managed Agents**

`allowed_domains` and `blocked_domains` are settings on the `web_search` and `web_fetch` entries in the agent toolset's `configs` (Claude Managed Agents, beta header `managed-agents-2026-04-01`). The first names the only hosts the tool can reach, and the second names hosts it cannot reach. Both sit alongside `enabled` and `permission_policy`. Java and PHP spell them `allowedDomains` and `blockedDomains`; C# and Go use `AllowedDomains` and `BlockedDomains`. In Python:

```python
client = Anthropic()

agent = client.beta.agents.create(
    name="Research Agent",
    model="claude-opus-5-6",
    tools=[
        {
            "type": "agent_toolset_20260401",
            "configs": [
                {"name": "web_search", "allowed_domains": ["docs.example.com", "arxiv.org"]},
                {"name": "web_fetch", "blocked_domains": ["ads.example.com"]},
            ],
        }
    ],
)
```